**Where `connection_id` comes from and where it goes**

`connection_id` is an `ocon_` ID, such as `ocon_01HV9Z`, for a `billing:attribution` connection in Claude Platform OAuth (beta). Of the two grants at the token endpoint, only `authorization_code` returns it; responses to the `refresh_token` grant leave it out. The app can later pass the same ID to the revocation endpoint, `https://auth.claude.com/v1/oauth/revoke`, whose parameter for ending one connection is also named `connection_id`.